**Q: Where do metric formulas and dashboard links go in a domain file built with the data-context-extractor skill?**

They go in two separate tables. In the domain template from Anthropic's Data Analyst plugin, Key Metrics gives each metric's definition, the table it comes from, its formula, and notes or caveats:

```markdown
| Metric | Definition | Table | Formula | Notes |
|---|---|---|---|---|
| [METRIC_1] | [DEFINITION] | [TABLE] | `[FORMULA]` | [CAVEATS] |
```

Related Dashboards, which is optional and marked "if applicable", lists each dashboard with its link and what to use it for:

```markdown
| Dashboard | Link | Use For |
|---|---|---|
| [DASHBOARD_1] | [URL] | [DESCRIPTION] |
```